After one configuration edit, the server behind a bike-share operator's maintenance-scheduling agent wouldn't start at all. The developer had changed only the way it reaches the model, moving it to the company's relay, and had left the rest of the old configuration in place.

In self-hosted Claude Managed Agents, that edit is a switch from another provider to the `gateway` provider. The `gateway` provider doesn't accept every setting, and the server won't start while a setting that it rejects is still present. `inference.model_fallback` is one example.

The order matters: remove every setting that `gateway` doesn't accept, and then switch providers. Here the developer deletes `inference.model_fallback` and any other unaccepted setting.

This switch is also the middle step of turning off streaming. It comes after raising the read timeouts of the gateway and its proxies to match `limits.model_call_timeout`, and before setting `inference.gateway.streaming` to `false`.